**Q: I want a Claude Code plugin installed at the project level. Tried `claude plugin install <plugin> --project`, which seemed the obvious guess, and it came back with `error: unknown option '--project'`. What's the real flag?**

`claude plugin install` in Claude Code doesn't have a `--project` flag. Project is a value you pass to `--scope`:

```shell
claude plugin install <plugin>@<marketplace> --scope project
```

Two things differ from what you typed. `--project` becomes `--scope project`, and the plugin is written as `<plugin>@<marketplace>`, where the marketplace is the catalog Claude Code installs it from. Run this from your shell, since it is the `claude` binary's form of the command.